A false alarm from risk detection in Claude Managed Agents can be cleared, but only in one direction: after the flag is dismissed, the action cannot be reversed. To clear it, find the row for the session in question, open its menu (the ⋯ icon), and choose **Dismiss session**.